**Telling credentials apart when a Claude Code gateway check fails**

Diagnosing a failure during an LLM gateway rollout for Claude Code is easier once you know who holds which secret. What each developer receives from the gateway is the developer key, shown as `<developer-key>`. What the administrator uses for the gateway's admin or test interface, in products that issue one, is the gateway administrative credential, shown as `<gateway-key>`. The secret that stays out of client commands, set on the gateway and passed to the upstream provider, is the provider credential.